Getting a response with data integrated from external tools takes several steps, and Anthropic says Claude performs them automatically once a request has Model Context Protocol (MCP) servers configured. After connecting to the specified servers and retrieving their tools, Claude reasons about the tool and arguments to use, then keeps executing tool calls agentically until the result is sufficient. Authentication and error handling are managed as well. This behavior belongs to the Anthropic API's MCP connector, introduced in beta with Claude Opus 4 and Sonnet 4 on May 22, 2025.